Priya maintains a setup script for her team's Windows laptops, and one step imports a certificate for the account that sandboxed commands run under. She wants to know whether that step is still required.

With the Anthropic Sandbox Runtime (srt), whose Windows support is in alpha, it is not. The setting `network.tlsTerminate` turns on TLS termination, which relies on a man-in-the-middle certificate authority (the MITM CA). On Windows, that CA does not have to be in the sandbox user's certificate store. Only Schannel clients read that store, and Schannel clients do not run inside the sandbox.

The two ways of installing the trust still exist: the library function `windowsTrustCa()` and the command `srt-win user trust-ca`. However, `initialize()` no longer checks for them, so Priya can drop the step from her script.